Priya runs a small bookkeeping practice and is building a chat assistant for her inbox. She wants it to offer one-click buttons such as "Send payment reminder to ACME Corp", and her prototype keeps the button logic in scattered global variables.

The email-agent demo in the anthropics/claude-agent-sdk-demos repository has a design for this. Its Actions Specification (v2) defines a TypeScript class, `ActionsManager`, in `ccsdk/actions-manager.ts`. The class loads action templates (reusable patterns with a handler function), stores action instances (templates that the chat agent filled in with precise parameters), executes the instances and logs each execution. Its state lives in two in-memory Maps:

```typescript
private templates: Map<string, {
  config: ActionTemplate;
  handler: Function;
}> = new Map();
private instances: Map<string, ActionInstance> = new Map();
```

The `templates` Map goes from template ID to `{ config, handler }`, and the `instances` Map goes from instance ID to `ActionInstance`.